**The `limit` parameter of List RBAC Roles**

`limit` is an optional numeric query parameter on the Claude API's List RBAC Roles endpoint, `GET /v1/organizations/rbac_roles`, a beta organization endpoint available only to Claude Enterprise organizations. It sets how many items are returned per page. The default is `20`, the minimum is `1` and the maximum is `1000`. This request asks for pages of 100 roles:

```bash
curl "https://api.anthropic.com/v1/organizations/rbac_roles?limit=100" \
    -H 'anthropic-version: 2026-10-21' \
    -H "Authorization: Bearer $ANTHROPIC_API_KEY"
```